An architecture firm's materials-research agent splits work across concurrent threads. The developer tracks time with a home-made stopwatch per thread and sums the results, then multiplies tokens by prices in a spreadsheet to estimate spend.

Claude Managed Agents (beta) already reports both numbers on the session object. Next to `budget`, the session's spend cap, sits a `usage` object:

- `usage.list_cost` is the list cost consumed so far, meaning everything the session used, priced at public list rates.
- `usage.active_seconds` is the running time on which the session's runtime cost is priced.

The stopwatch sum overstates running time, because session-level `active_seconds` counts overlapping activity from concurrent threads once. Two threads busy during the same minute contribute one minute. Java and PHP name the fields `usage.listCost` and `usage.activeSeconds`; C# and Go use `Usage.ListCost` and `Usage.ActiveSeconds`.